Before he schedules anything, the head of a hotel's front desk wants to size up a new check-in procedure. He suspects the night staff will dislike it, but he has not written down why or how big the shift is.

Sizing up is the job of Assess, the first of four stages (assess, plan, execute, sustain) in the framework that the change-request skill of Anthropic's Operations plugin has Claude apply. Assess asks four questions:

- What is changing?
- Who is affected?
- How significant is the change? The rating is Low, Medium or High.
- What resistance should we expect?

He can type `/change-request` with a description of the new procedure. His worry about the night staff belongs under the last question, so expected resistance is on record before the Plan stage begins.